A podcast network's producer tool registers a show's Slack channel and, in that same call, says how Claude should behave around guest hosts. The call returns successfully, the tool reports "done", and a little later an editor finds that her Claude session on show notes has ended.

This is expected in the Claude Tag API (beta, Claude Enterprise organizations only). Changing a channel's `guest_policy`, the setting for what Claude does while a Slack guest is present, can end the channel's running sessions. That holds even when Set Up Slack Channel makes the change, for example with this body:

```json
{"settings": {"guest_policy": {"type": "allow"}}}
```

The sessions end in the background, and the response doesn't wait for them, so a returned response doesn't mean they've finished ending. The tool can warn producers before it sends the request.